**Adapting tunnel compromise commands to your install**

Before running commands against a compromised Claude Enterprise MCP tunnel, match them to the way the stack was deployed. Unless a particular step differs, Docker Compose users work from the install's deployment directory. Teams deploying with `kubectl apply` (Kustomize included) or Argo CD fall back on the Helm steps whenever no tool-specific instruction exists. Those Helm steps are written for a `values.yaml` file and a default name, which you replace throughout if your install was named differently. That default name is `mcp-tunnel`.